`Cannot use '<path>': it is or leads to a device or process file` means that Claude Code won't use the path shown in the message. The wording covers two cases: the path is itself a device or process file, or it leads to one. To continue, give Claude a path that doesn't lead into `/proc` or `/dev`.